**`MyAuthListener` and `onAuthenticationReturn`**

`MyAuthListener` is the listener class in the Windows Meeting SDK example of the Zoom plugin (anthropics/knowledge-work-plugins). It derives from `IAuthServiceEvent` and overrides `onAuthenticationReturn(AuthResult ret)`, the callback that receives the authentication result. When `ret == AUTHRET_SUCCESS`, it sets the flag `g_authenticated`. The interface's other required methods must be implemented too, and the listener is registered through `authService->SetEvent(...)`.

```cpp
class MyAuthListener : public IAuthServiceEvent {
public:
    void onAuthenticationReturn(AuthResult ret) override {
        std::cout << "Auth callback received!" << std::endl;
        if (ret == AUTHRET_SUCCESS) {
            g_authenticated = true;
        }
    }
    // ... other required methods ...
};

authService->SetEvent(new MyAuthListener());
```